**`resourceSubscriptions` in `subscriptions/listen`**

`resourceSubscriptions` is an optional string array inside the `notifications` param of the Model Context Protocol (MCP) `subscriptions/listen` request. It subscribes the client to `notifications/resources/updated` for the specific resource URIs it lists. SEP-2575, a Final proposal created 2025-06-18, makes this field the replacement for the `resources/subscribe` RPC. Its TypeScript declaration is:

```ts
resourceSubscriptions?: string[];
```

SEP-2575 shows the design as accepted, and authoritative requirements live in the current MCP specification.